**Which Claude connectors should a marketer add first?**

*New to Claude, setting it up for marketing. There are a lot of connectors. Order?*

Start with HubSpot and Amplitude, then add Google Drive. A connector gives Claude access to a tool your team already uses, and each of these covers a different part of launch work. HubSpot supplies email results and campaign data for a launch readout. Amplitude supplies sign-ups and product numbers for a weekly readout. Google Drive holds past launch decks, published posts and your metric definitions. A Canva connector is available too, for designs and templates your team keeps in Canva. If your team relies on other tools, browse the full list of marketing connectors.